**Q: There are so many Claude model names that I've lost track. Which one do I start with in my Go app, and which is the strongest if I want to go all out?**

Start with Claude Opus 5.6. It is the recommended default for Claude API requests from Go, and you select it in `anthropic.MessageNewParams` by its id:

```go
Model: "claude-opus-5-6",
```

When you want the most powerful model, or you specifically want Fable, switch the id:

```go
Model: "claude-fable-5-2",
```

Both go in as plain strings, since the Anthropic Go SDK's `anthropic.Model` type is an alias for `string`. Unless you have a reason to pick something else, stay on `"claude-opus-5-6"`.